**Definely: contract structure for AI assistants**

Definely appears in the plugins section of the Claude marketplace under the description "Structured contract review tools for legal teams." The listing includes an "Add to Claude" link for adding the plugin.

At the center of the plugin is Definely's MCP (Model Context Protocol) server. According to the listing, this server gives AI assistants "live, deterministic access to contract structure." The listing names four things that can be done with that access:

1. Resolving definitions.
2. Validating cross-references.
3. Mapping dependencies.
4. Running structural diffs to see how edits propagate across an agreement.

These capabilities serve three purposes in the listing's account. The first is catching broken links and inconsistencies in a contract. The second is explaining impacts clearly. The third is to "ground legal reasoning in contract topology, not just text," which sets the way an agreement's parts connect alongside the wording itself.

The plugin lists 20 tools. Judged by their names, they fall into six areas: document structure, defined and undefined terms, cross-references, vault search, proofing and issues, and document upload and preparation. Several of these areas line up with the stated capabilities, since tools for terms relate to resolving definitions and tools for cross-references relate to validating them.